**Claude Code keeps asking before it runs my lint and test scripts, which is getting tedious. I'd also like it to stay out of my `.env` files. Can one config handle both?**

Yes. Put this in `~/.claude/settings.json`, the user settings file that applies to you in every project on the machine:

```json
{
  "permissions": {
    "allow": [
      "Bash(npm run lint)",
      "Bash(npm run test *)"
    ],
    "deny": [
      "Read(./.env)",
      "Read(./.env.*)"
    ]
  }
}
```

Every entry under `permissions` is a rule naming a tool and what that tool may do. The two `allow` rules let Claude Code run your lint and test commands without asking, and the two `deny` rules stop it from reading `.env` files. Save the file, then run `/status` in Claude Code to check that it loaded.